**Long reports that stop partway**

Jonas generates lengthy market reports with Claude. When a response runs out of room, his script tries to detect the broken last piece, trim it and work out whether the job can go on.

The `resumption` parameter of the beta Messages API pauses the turn at a limit instead of ending it:

```json
{"resumption": {"type": "enabled"}}
```

With this setting, a response that stops at `max_tokens`, the server timeout, `pause_turn` or a refusal leaves any incomplete block out of `content`. The field `stop_details.resumption` then says whether a token continues the turn, so Jonas should check it each time before he assumes that a token exists.

He has to opt in. The default, `{"type": "disabled"}`, ends the response at a limit and returns no token.